# How to announce file support to Claude and read what each call supports

File transfers between Claude and a remote MCP server rest on two declarations, one from the server and one from the client. Both use the experimental extension `io.modelcontextprotocol/files` and MCP revision 2026-07-28.

**1. List the extension in the `server/discover` response.** It goes under `capabilities.extensions`. A server that takes uploads answers like this, with the response's other members left out:

```json
{
  "supportedVersions": ["2026-07-28"],
  "capabilities": {
    "extensions": {
      "io.modelcontextprotocol/files": { "upload": {} }
    }
  }
}
```

A server that only returns files sets the value to `{}`. Don't add `download` here, since it is a client setting.

**2. Keep discovery fast and uniform.** Respond well within two seconds, identically on every server instance, and identically for every account. The exception is a server that turns on revision 2026-07-28 account by account. It answers accounts without the revision with error `-32022`, as a JSON body with HTTP status `400`, and lists the revisions that they can use in `data.supported`.

**3. Read `params._meta` on every `tools/call`.** A request of revision 2026-07-28 can declare `upload`, `download`, both, or neither. This value declares both:

```json
{
  "io.modelcontextprotocol/clientCapabilities": {
    "extensions": {
      "io.modelcontextprotocol/files": { "upload": {}, "download": {} }
    }
  }
}
```

**4. Handle the two special cases.** A request of an older revision counts as declaring neither capability. A declaration with a `revision` field whose value the server doesn't know counts as no declaration of the extension.